**A ticket to "add retries" to a board-game rules bot**

The backlog of a board-game rules bot contains a ticket: add repeated attempts so that a brief hiccup does not lose a player's question. The bot calls the Claude API through Anthropic's Python SDK, and the assigned developer has started sketching a loop with growing pauses.

That behavior already exists in the client. The Anthropic SDKs automatically retry 429 and 5xx responses with exponential backoff, meaning that the wait grows from one attempt to the next. The default setting is `max_retries=2`. What remains for the ticket is deciding what the player sees when those retries also fail.

The built-in retries have a limit worth noting on the ticket. A 429 caused by the usage tier's monthly spend cap persists until access resumes, so no number of automatic attempts gets past it.